The capacity of **Test users** on a Sign in with Claude OAuth app (beta) is 10 people. While the app is in testing, only those people can sign in, and the person who created the app is already a test user. Everyone else is shown a message that the app is in testing. Should such a person return to your app, the app receives `access_denied`.